# Decision guide: credentials and endpoint for a Claude apps gateway Bedrock upstream

Sending Claude apps gateway inference through Amazon Bedrock takes an upstream in `gateway.yaml` with `provider: bedrock`, a `region`, and an `auth` block. Two questions settle the rest.

## Where does the gateway run?

Prefer `auth: {}`. With an empty block, the AWS SDK's default credential chain finds credentials in environment variables, `~/.aws/credentials`, an ECS task role, EC2 instance metadata, or IRSA on EKS.

| Host | What to set up |
| - | - |
| EKS | Create an IAM role with the Bedrock policy and a trust policy for the cluster's OIDC provider, scoped to the gateway's service account. Annotate that service account with `eks.amazonaws.com/role-arn: arn:aws:iam::<acct>:role/claude-gateway`. |
| ECS | Attach the IAM role to the task definition. |
| EC2 | Attach the IAM role to the instance profile. |
| Anywhere else | Pass `AWS_ACCESS_KEY_ID`, `AWS_SECRET_ACCESS_KEY`, and `AWS_SESSION_TOKEN` as environment variables, or set credentials in `auth:` with `${VAR}` expansion. |

On EKS, ECS, and EC2, `auth: {}` picks up the role with no further configuration.

## Which endpoint should requests reach?

Add `base_url` when you have a FIPS or VPC-endpoint deployment, since it overrides the bedrock-runtime endpoint:

```yaml
upstreams:
  - provider: bedrock
    region: us-east-1
    auth: {}
    base_url: https://bedrock-runtime-fips.us-east-1.amazonaws.com
```

Otherwise omit it and keep only `region`, which names the API endpoint region.